Claude Platform on AWS makes preserved thinking available through both the Messages API and Managed Agents. The feature determines which thinking blocks, Claude's reasoning from earlier turns, the model can use when they are sent back. Seven models are covered in each API: Claude Fable 5.2, Fable 5.1, Opus 5.6, Opus 5.5, Sonnet 5.6, Sonnet 5.5, and Haiku 5.5. Claude Mythos 5.2 and Claude Mythos 5.1 are not listed for this platform.